An IT administrator supports two hundred developers who use Claude Code. Several have asked about a new experimental way of starting sessions. She wants to try it herself and then decide whether the company allows it.

The feature is Code Mode, and `CLAUDE_CODE_EXPERIMENTAL_CODE_MODE` controls it. A value of `1` starts Claude Code sessions in Code Mode:

```bash
export CLAUDE_CODE_EXPERIMENTAL_CODE_MODE=1
claude
```

A value of `0` keeps it off. Placed in managed settings, `0` blocks Code Mode for the organization, which is the step she would take if the trial doesn't convince her.

Code Mode is experimental and comes with version and account requirements, so `1` alone may not be enough on a given machine. The variable also doesn't count in every settings file.